**A Claude invite link that sends a request to the admin instead of adding you**

Sometimes a person follows the invite link for a Claude Team or Enterprise organization and, instead of becoming a member, is told that their request went to their admin. The person hasn't been added yet. Approval becomes possible when a seat frees up, and an admin grants it. Anyone who uses the link gets this outcome while the organization is at its seat limit.